**A Compliance API activity shows `"control": "directory_sync_enabled"` and `"action": "attested"`. That means somebody switched directory sync on, right?**

No, that activity records a statement about the control. In a Security posture activity (type `org_security_control_attestation_updated`), `control` names a security control, meaning one recommended setting or practice. Here that control is `directory_sync_enabled`.

The `action` field tells you what happened to the control's attestation, which is a person's recorded statement about that control. The value `attested` means an attestation was recorded for a control that had none before. What the person stated is in a separate field, `status`. An activity can pair `attested` with the status `accepted_risk`, in which case the control is not in place at all.